# Decision guide: planning a Claude Managed Agents deployment on Amazon Bedrock

**Who operates and bills the service?** On Amazon Bedrock, Claude Managed Agents is a beta that AWS both operates and bills. Your code calls Amazon Bedrock, and your AWS credentials provide the signature on each request.

**Where should the built-in tools run?** The agent toolset, meaning the agent's built-in tools, needs a sandbox. There are two options:

- Pick your AWS account to have Amazon Bedrock AgentCore Runtime execute the tools. Each session gets a container of its own.
- Pick your own machine to host the sandbox yourself.

You select the sandbox when you create each session, so one decision doesn't bind later sessions.

**Where should the model run?** This setting is on the agent. Its `model` field (`Model` in the C# and Go SDKs) holds the inference profile ID of a Claude model, and the prefix of that ID sets the location. Prefixes include `us.`, `eu.` and `global.`. An agent in a US region could use `us.anthropic.claude-sonnet-5-5`.

**What starts a session?** Your application can create sessions itself. For work that recurs at set times, Amazon EventBridge Scheduler can start sessions on a schedule.

**SDK or REST?** A team that already uses the SDK packages for Claude in Amazon Bedrock only needs to upgrade them, since those packages include the client for Claude Managed Agents. A new project installs the latest version. A team that works without an SDK uses the REST API, and AWS's guide to Claude Managed Agents links to the reference.